A podcast production tool writes episode titles with `claude-haiku-5-5` and long show notes with `claude-opus-5-6`. Its developer maintains a hand-written table recording which model can be reached through which interface, and consults it before every upgrade.

For Claude's Messages API (`/v1/messages`), which gives direct prompting access to Claude, that table adds nothing, because every Claude model is served through it. Both jobs can share one request function and differ in the `model` value. Two cautions remain. All requests to a model that is retired on the platform in use fail, and individual features can depend on the model; prefilling a response, for instance, is accepted only on Claude 4.5 and earlier models.

On data handling, the Messages API is eligible for HIPAA readiness. It is eligible for zero data retention too, with restrictions that apply to Covered Models.